**`notifications/tasks` in the MCP Tasks Extension**

`notifications/tasks` is the notification through which a Model Context Protocol (MCP) server MAY push status updates for an asynchronous task. The Tasks Extension (SEP-2663, created 2026-04-27) makes it optional and additional to servicing client polls. Its params combine the standard notification params with the `Task` shape, which carries the task's status:

```typescript
export type TaskStatusNotificationParams = NotificationParams & Task;

export interface TaskStatusNotification extends JSONRPCNotification {
  method: "notifications/tasks";
  params: TaskStatusNotificationParams;
}
```